`allowedChannelPlugins` is a managed-only Claude Code setting that chooses which channel plugins can push messages into sessions in an organization. Each entry names a plugin and the marketplace it comes from. When the key is set, Claude Code uses that list in place of the default Anthropic allowlist; when it is unset, the Anthropic allowlist applies. The key takes effect only after channels pass the `channelsEnabled` gate for the account. On Team and Enterprise plans, and on Anthropic Console accounts with managed settings, passing that gate means `channelsEnabled: true`.